**How MCP authorization extension versions relate to core MCP**

The versioning cycle of the core Model Context Protocol is also the cycle that its authorization extensions track. When the need arises, an extension is allowed to depart from it and version itself separately. These extensions define additional authorization mechanisms, and the MCP authorization specification dated 2026-07-28 sums up the arrangement by listing them as "versioned independently", next to optional, additive and composable.